**Q: We've secured regular software for years. Why would AI agents need anything different from what we already do?**

Anthropic's guide "Zero Trust for AI Agents" says that agentic AI introduces capabilities that existing security models were not designed to address. The difference lies in how the systems run. Traditional software executes predefined logic. Agentic AI systems instead execute multi-step operations with varying degrees of autonomy. The guide traces several security considerations to this shift, including agents acting without human approval at each step, using tools to reach external resources, interpreting instructions, keeping memory across sessions and communicating with other agents.